Unreadable labels, overlapping elements, colors that are hard to tell apart, and a chart that hides the story of its data are the faults Claude is asked to catch before delivering a figure. The method is to read the PNG back after rendering, look at it, correct what is wrong, and render again until the result is right. This check is the fourth and last step of the graphing skill, found in the claude-tag-data-viz plugin of anthropics/claude-tag-plugins.